**Q: I'm writing my own listener for the email-agent demo in claude-agent-sdk-demos. Do any of the examples show what to do if archiving throws?**

The TypeScript `auto_archive_newsletters` example does. It puts its three `ListenerContext` calls, `archiveEmail`, `markAsRead` and `notify`, inside a single try/catch block and logs the failure:

```typescript
try {
  await context.archiveEmail(email.messageId);
  await context.markAsRead(email.messageId);

  await context.notify(`📦 Auto-archived newsletter: "${email.subject}"`, {
    priority: "low"
  });
} catch (error) {
  console.error("Failed to archive:", error);
}
```

Because all three awaited calls share one `try`, an error in any of them jumps to the `catch`, skips the remaining calls and is written with `console.error("Failed to archive:", error)`. The same pattern fits your own handler.